A flashcard deck helps engineers at a ticketing startup learn the tools behind their concert-listing writer. One card is still unanswered: does the part that grades and revises the agent's listings have its own HIPAA status, separate from the agent service around it?

The answer for the back of the card is no. That part is the outcomes feature of Claude Managed Agents, in which the developer supplies a description and a rubric and the agent iterates on feedback from a grader. Managed Agents is not eligible for HIPAA, and that status applies to all of its sub-features. Outcomes, being one of them, are not eligible for HIPAA either.

The card should keep this apart from zero data retention (ZDR). Outcomes, which are in beta, are also ineligible for ZDR, but that rule has an exception for self-hosted Managed Agents under Legacy ZDR.